**Which types do I import to read Claude batch results in Java, and does anything need closing afterwards?**

Two imports cover it. For the Message Batches API, `client.messages().batches().resultsStreaming(batch.id())` returns a `StreamResponse<MessageBatchIndividualResponse>`, in which each `MessageBatchIndividualResponse` is the outcome of one request. Open it in a try-with-resources block so that it is closed when you finish, and iterate with `results.stream().forEach(...)`:

```java
import com.anthropic.core.http.StreamResponse;
import com.anthropic.models.messages.batches.MessageBatchIndividualResponse;

try (StreamResponse<MessageBatchIndividualResponse> results =
        client.messages().batches().resultsStreaming(batch.id())) {
    results.stream().forEach(response -> System.out.println(response.customId()));
}
```

Here `batch` is the `MessageBatch` whose processing has ended. The items arrive in any order, so identify each by `customId()`, the ID set when the request was built. Results stay available for 29 days after the batch's creation.